**Getting file snapshots in an Agent SDK session or a `-p` run**

Writing `"fileCheckpointingEnabled": true` in a settings file won't give you snapshots of Claude's file edits in an Agent SDK session or a Claude Code `-p` run, because that value is ignored there. Each mode has its own switch. An Agent SDK session uses the SDK's `enableFileCheckpointing` option, and a bare `-p` run uses `CLAUDE_CODE_ENABLE_SDK_FILE_CHECKPOINTING=true`. Neither switch works when managed settings from your organization contain `"fileCheckpointingEnabled": false` and Claude Code is v2.1.331 or later.